Once a Claude Enterprise MCP tunnel host has finished moving to a second Compose project, `docker compose ps` shows that project's containers and `.env` holds its name in `COMPOSE_PROJECT_NAME`. One chained command produces this state. It takes the old project name from `OLD` and the new one from `NEW`, stops and removes the old project, and updates `.env`:

```bash
docker compose -p "${OLD:?}" stop tunnel-client && docker compose -p "${OLD:?}" down &&
  sed -i."${NEW:?}" '/^COMPOSE_PROJECT_NAME=/d' .env && rm ".env.$NEW" &&
  printf '\nCOMPOSE_PROJECT_NAME=%s\n' "$NEW" >> .env && unset OLD NEW
```

That command is step 5, "Stop the first project", which ends the no-gap Docker Compose change.